`limited` networking is a network setting for cloud sandboxes in Claude Managed Agents, a beta feature that uses the `managed-agents-2026-04-01` header. Sandboxes with this setting are subject to Claude API restrictions: the API rejects some of the calls that come from them. A rejection can happen when the API key is valid and `api.anthropic.com` is an allowed host. To keep such a call working, move it out of the sandbox.